**Host context fields: `containerDimensions`, `deviceCapabilities.touch`, `safeAreaInsets`**

`containerDimensions`, `deviceCapabilities.touch` and `safeAreaInsets` are layout and input fields in the host context that `@modelcontextprotocol/ext-apps` provides to an MCP app widget, read with `app.getHostContext()`. Anthropic's `build-mcp-app` skill advises sizing the render to `containerDimensions.{maxHeight,width}` instead of hard-coded pixels. `deviceCapabilities.touch` tells the widget to switch hover-only affordances to tap, using `pointerdown`. `safeAreaInsets` supplies padding for notches and for the composer overlay.